**Dropping old turns without wasting cache restarts**

A coding session on the Claude API has run long, and its early content adds to what the model reads. Removing that content server-side helps, under two conditions. Every removal restarts the cache from the spot where it happens, so each one must be large enough to justify that. The eval must also test whether recall holds up afterward. The feature that does this clearing is context editing.